After a brewery's server came back from a restart, the timeline for its batch-report agent showed the agent pausing later than it really had. The developer was stamping each entry with a time read from the request headers.

Claude Managed Agents webhooks, the signed POSTs that Anthropic sends when a resource such as a session changes state, carry two clocks with separate meanings:

| Where | Name | Records |
|---|---|---|
| JSON body | `created_at` | When the event occurred |
| HTTP header | `webhook-timestamp` | When this delivery attempt was made |

A timeline of what the agent did should be built from `created_at`, which looks like `"2026-03-18T14:05:22Z"`. The header describes the attempt instead, so on a retry it tells the brewery when Anthropic tried again and says nothing about when the session paused. It remains useful in a log of delivery attempts.